**Timeline: Claude at Mercado Libre**

The stages below follow Anthropic's customer case study of Mercado Libre, the Latin American e-commerce and financial technology company.

**2025: early adoption.** Mercado Libre became one of the earliest adopters of Claude Code. In that year, Claude wrote about 40% of the code the company shipped to production, and a human engineer reviewed that code before release.

**By 2026: the balance shifts.** Code written by humans had become the exception at Mercado Libre.

**Q2 2026: measured output.** Compared with the same quarter a year earlier, code submissions were up 110%, merged code was up more than 100%, and deployments were up nearly 75%. Rollbacks fell year over year, which the case study reports as quality improving alongside volume.

**After engineering: finance.** Mercado Libre then extended Claude to non-engineering teams, starting with finance. Most of that team adopted Claude Cowork within a month. Using shared skills, it produced branded presentations in minutes, a task that had taken several people hours each week.

**After finance: the wider business.** Cowork spread to marketing, HR, legal, compliance, and the business and commercial teams. It reached more than 26,500 people in those teams, and 78% of them were active weekly. Some procurement teams built Claude-powered agents of their own to answer supplier questions, without IT's involvement.

**At publication.** More than 23,000 Mercado Libre developers used Claude Code.

**Planned next.** The company's near-term goal was to have 90% of its coding run autonomously, including the whole pull-request review process. It also planned to merge its separate backend, frontend and database roles into one builder role, with agents filling the gaps.